Olu manages the catalog for a company that sells camping cookware in many sizes and colors. He is reviewing how items are recorded at ShipBob, including their variants, their classification and how they must be packed, and he wants to know whether Claude can reach those records.

Products are one of the kinds of data that the ShipBob connector makes available to Claude through live access. The connector, listed in the Claude marketplace, has seven product tools:

```
products-get-product
products-get-product-by-productid
products-get-variants-by-productid
products-get-taxonomy
products-get-taxonomy-by-id
products-get-packaging-requirement
products-get-parent-by-id
```

The names map onto Olu's review. For variants there is `products-get-variants-by-productid`. For classification there are two taxonomy tools, `products-get-taxonomy` and `products-get-taxonomy-by-id`. For packing there is `products-get-packaging-requirement`. The set is rounded out by `products-get-product`, its counterpart `products-get-product-by-productid`, and `products-get-parent-by-id`. All seven begin with the prefix `products-get-`.